A developer joining a garden-center team opens the repository and wonders which abilities the store's agent already has and which backend pieces are real. The project notes answer her only if they were kept current the last time something was added.

The `/add-commerce-flow` command in the commerce-builder plugin for Claude Code, from anthropics/commerce-agents, makes that update its last step. It tells Claude to update the decision record with the flow indexed and the methods wired, and then to suggest `/author-commerce-evals`. The record is the `## Commerce agent decision record` section of the project's `CLAUDE.md`, which the same command reads in Step 1 to learn the role, the renderer modes, which backend methods are stubs and the v1 index. The suggested command builds the eval suite: a runner, the first ten cases against the store's catalog, and a replay gate for CI.